**Q: We have a contractor who works with us a few weeks each quarter. On Claude Enterprise, do I have to delete her from the org every time she's off the project?**

No. Claude Enterprise plans have a setting called "No seat assigned" that is meant for this situation. It takes away a member's access to Claude temporarily while leaving that person in your organization. Contractors and teammates who need access only intermittently are the typical cases.

When her engagement pauses, switch her to "No seat assigned" in Organization settings > Members. She remains a member of the organization but can't use Claude until she is given a seat again, which you do from the same page when she returns.